Swapping Datadog for Grafana, or PagerDuty for Opsgenie, requires no skill changes in Anthropic's On-Call Kit. The reason is that the kit's skills (markdown files instructing Claude on one job each) speak of capabilities such as the pager, code host, log store or metrics source instead of vendor products. The link from a capability to a real tool, say from "metrics" to "Grafana", is a single line known as a capability binding, and those lines live in a generated file named `STACK.md`.